The Bitly plugin's listing in the Claude marketplace says that the plugin gives access to 27 tools. The listing describes their range as "link creation, analytics, organizational management, and more". On the strength of that range, it calls the plugin "the most complete link management solution available in any AI assistant". That comparison is the listing's own claim about the product.